**Q: My key is exported in my terminal, so why does the Claude Code worker say "Could not resolve authentication method"?**

Having it in your interactive shell isn't enough. The error means the session reached the API client with no credential, and what matters is the environment that launches the worker. Make sure your credential is set there: `ANTHROPIC_API_KEY`, `CLAUDE_CODE_OAUTH_TOKEN`, or your cloud provider credentials, whichever you use.

To verify, open an interactive Claude Code session in that same environment and run:

```text
/status
```

The output tells you which credential source resolves there. If this is a background or cloud session and credentials are already configured, also upgrade to v2.1.176 or later.